Step 1 of the Claude for Manufacturing `onboarding` skill asks one open question per category, names no product as an option, and accepts any name or none:

```
ERP / invoicing    "What do you use for orders and invoicing?"
Design / CAD       "What do you use for design or CAD, if anything?"
Maintenance / CMMS "What do you use for maintenance, if anything?"
Documents / mail   "What do you use for documents and email?"
```

It is a reachability and shape check, and no business data is pulled. Each choice goes under `### Systems` in the profile with a state of `live (supported)`, `live (custom)`, `file` or `none`.